**Comparison: Three tl;dv Roles, Three Views of Claude**

Three people from tl;dv, a meeting intelligence platform, are quoted in the Claude case study about the company. Each emphasized something different.

| Speaker | Role at tl;dv | Main emphasis |
|---|---|---|
| Raphael Allstadt | Co-founder and CEO | What the product became and could become |
| Yalin Gunayer | AI Engineer | Uninterrupted service and developer resources |
| Aranzazu del Castillo Figueruelo | Designer and Researcher | Output consistent enough for interfaces |

**The CEO's view.** Allstadt said that incorporating Claude let tl;dv synthesize insights across multiple meetings and deliver actionable recommendations, so that the platform evolved "from a meeting recap tool to a powerful intelligence engine." He also envisioned AI changing onboarding and knowledge transfer in organizations. A new hire could get up to speed from a few summaries, and a person taking over a customer account could instantly understand its full context.

**The engineer's view.** Gunayer called Anthropic "the undisputed winner" for tl;dv, on the grounds that Claude let the company serve users without interruptions or delays. The evidence Gunayer cited was consistently fast response times, high uptime, and excellent documentation and SDKs (software development kits).

**The designer's view.** "Reliability and consistency really matter for the Product Team," said del Castillo Figueruelo, who explained that embedding AI in more sophisticated user interfaces requires consistent, well-formatted results and that Anthropic was the only AI to satisfy tl;dv's requirements. The case study reports that the quality and consistency of Claude's output allowed tl;dv to build AI-generated insights into graphs and dashboards.